A label like "2 of 5" appears when multiple permission requests are stacked up waiting for an answer. Alongside that counter, file edit prompts became the visual model for others: commands for Bash, PowerShell and Monitor sit between dashed lines, and the prompts for notebook edit, workflow script, Claude in Chrome, sandbox network, file read, skill and fetch share the same look. These updates to permission prompts shipped in Claude Code 2.1.286.